A manufacturer gives Claude Enterprise access to production schedules over an MCP tunnel. During cleanup after a token leak, an Owner revokes a certificate authority (CA) that looked stale. Requests through one plant's install start failing at once.

That result is expected. When a CA on an MCP tunnel is revoked, requests fail immediately on any install that still uses it. They keep failing until an Owner adds the CA again or the CA is replaced.

Which of those two fixes is allowed depends on the CA's key. Never add a CA again if its key could be exposed. If the plant's key could have been read by someone else, replacement is the only path, even though adding the CA back looks quicker. To avoid the surprise, have the engineer list the CAs in use before the Owner revokes any certificate.